A developer is adding an upload button to a recipe app so that cooks can show Claude what is in their fridge. The file picker currently accepts anything, and the developer needs to decide which formats to let through.

The Messages API supports four media types for images: `image/jpeg`, `image/png`, `image/gif`, and `image/webp`. A media type is the standard label for a file's format, so these correspond to JPEG, PNG, GIF and WebP pictures. The app can limit its picker to those four, or convert other formats to one of them before calling Claude. A Python check is short:

```python
SUPPORTED = ("image/jpeg", "image/png", "image/gif", "image/webp")
if upload_type not in SUPPORTED:
    raise ValueError(f"Unsupported image type: {upload_type}")
```

When the app sends the picture with the `base64` source type, this label goes in the `media_type` field of the image block's `source` object.